# Questions and answers: a Windows policy that Claude Desktop on 3P seems to ignore

**I grouped the values in a subkey of `HKLM\SOFTWARE\Policies\Claude`. Is that allowed?**
No. Claude Desktop on third-party (3P) never reads subkeys. Move every value directly under the policy key.

**Which registry type should each value have?**
`REG_SZ`. Boolean and integer keys may use `REG_DWORD` instead, which the app reads as a decimal value.

**My model list is a `REG_MULTI_SZ`. Why is it missing?**
The app doesn't read `REG_MULTI_SZ`, `REG_QWORD`, or `REG_BINARY`, and a configuration key written with one of them counts as unset. Store `inferenceModels` as a `REG_SZ` containing `["claude-sonnet-5","claude-opus-5"]`.

**What is wrong with `REG_EXPAND_SZ`?**
The app cannot read the value, but its existence makes the app treat machine policy as present. When machine policy is present, `HKCU\SOFTWARE\Policies\Claude` is ignored entirely.

**Can I set one field with a value named `inferenceGatewayOidc.clientId`?**
Dotted names are never read. Keys such as `inferenceGatewayOidc`, `inferenceModels`, `managedMcpServers`, `allowedEgressHosts`, and `otlpHeaders` each hold a complete JSON document in a single value.

**I fixed the policy. When will running apps see it?**
On Claude Desktop 1.46388.1 or later, a running app detects changed managed configuration at its next re-check, every 10 minutes unless `configRecheckIntervalMinutes` says otherwise. For most settings it then asks the user to restart, and makes the restart compulsory after `relaunchEnforcementHours`, which defaults to 24 hours. A changed response from a bootstrap server gets the same re-check and restart window.